**`saved as your default for new sessions` on Claude Code before v2.1.265**

The phrase `saved as your default for new sessions` appeared in Claude Code's model switch notice, the message shown after picking a model with `/model`. Before v2.1.265, the notice used this phrase even when the write to the user settings file, `~/.claude/settings.json`, failed. On those versions the wording therefore didn't prove that the default had been stored. A failed write leaves the default unchanged, and the next session starts on the old value.